Whether a rate limit breaks a request that uses the Claude API's beta advisor tool depends on which model hit it. The executor model runs the request, so a limit there ends everything with HTTP 429. A limit on the advisor model is milder: the request survives and the executor continues without further advice. Advisor consultations and direct calls to that model draw on one per-model bucket. The code that marks an advisor-side limit inside the tool result is `too_many_requests`.